Sealed Safety Data is the category in Enterprise Frontier Safeguards (EFS, in beta) that holds prompts, responses, and model reasoning, encrypted in Anthropic's format for automated safety monitoring. Its retention period is up to 28 days after the request is sent. That figure is identical on all three platforms where EFS runs: Claude Platform, Claude Platform on AWS, and Claude Models on Google Cloud (Anthropic managed). EFS requires this data to go to a bucket in the customer's own cloud account, and the customer's team can't read it there.